**Q: If I let Binder Gauntlet submit more Kubernetes Jobs than we have GPUs for, the extras just queue harmlessly, since the deadline only starts once they're running. Right?**

Only the queueing part is right. The cluster README for Anthropic's Binder Gauntlet plugin, covering Route B where each GPU step of binder design is a batch job, warns that Jobs beyond your GPU quota sit `Pending` and that a Job's deadline counts that waiting time. Time in the queue therefore uses up the time allowed for the work. This is why the README's Kubernetes checklist includes a GPU quota you know, and why its rules let the Claude Code session run several jobs at once only up to the quota you state.